The cold-start-interview skill in the corporate-legal plugin (Anthropic's claude-for-legal repository) takes four flags, shown in its argument hint:

```
[--redo | --new-deal | --check-integrations | --module [m&a | board | public | entities]]
```

`--redo` runs a full re-interview and overwrites all sections of the practice profile. `--module` adds or refreshes a single practice-area module. `--new-deal` skips house setup and goes straight to per-deal context, and it applies to the M&A module only. `--check-integrations` re-checks which integrations are connected.